The ID `claude-fable-5-1` selects Claude Fable 5.1 on five platforms: the Claude API, Microsoft Foundry, Claude Platform on AWS, Claude Models on Google Cloud (Google managed), and Claude Models on Google Cloud (Anthropic managed). Amazon Bedrock is the exception and adds prefixes:

- Amazon Bedrock: `anthropic.claude-fable-5-1`
- Amazon Bedrock (bedrock-runtime): `global.anthropic.claude-fable-5-1`

Claude Platform on AWS uses the plain, unprefixed form, even though Amazon Bedrock does not.